**Reference: What Each Claude Skill Reads on Anthropic's Business Development Team**

This sheet lists skills that Anthropic business development rep John Albert described on August 7, 2026, organized by their inputs and outputs.

**Inbox skill.** Its inputs are a thin system prompt, the team's sales knowledge base (context and product facts), and a profile of the rep's writing style. Reps build that profile with a voice skill that reads their own documents, messages, and emails.

**No-show skill.** Built by Albert, it watches Gmail and Google Calendar. Its output is a notification when a meeting is a no-show or a prospect goes dark, allowing a quick follow-up.

**New-lead skill.** Through the team's CRM connector, it scans for all new leads on a schedule throughout the day and drafts a personalized first touch.

**Pipeline scanner skill.** It reads internal guidance on opportunity stages and checks that against activity in Gmail and Gong. Albert's example is a customer who has been met and has moved on to pricing questions, whose opportunity should probably progress a stage. Every Salesforce update is proposed with evidence and waits for approval, and the reason for an edit or rejection is recorded to avoid repeating the mistake.

**Overnight prospecting skill.** Claude connects to Salesforce, sales tools like Apollo and Common Room, Gong, and the data warehouse. It performs deep research and validates it against team-curated outbound guidance and ideal customer profile (ICP) criteria.

**Call coach skill.** Gong transcripts are evaluated against the team's discovery call playbook. Each call's scorecard carries the top three things done well, the top three areas to improve, an explicit pass or fail on the team's criteria, and one highest-leverage thing to practice next.